Claude Fable 5.2 and Claude Mythos 5.2 sit at the top of Anthropic's fast mode price list, at $16 per million input tokens and $80 per million output tokens. Fast mode is the premium setting for up to 2.5x higher output tokens per second. The rate is flat over the full context window, so a request with more than 200k input tokens pays the same per-token price as a short one, and that holds for every listed fast mode price. Mythos 5.2 has limited availability, for organizations verified through Anthropic's verification programs.